**Worked Example: A Used Car Listing on Autotrader Private Seller Exchange**

Autotrader is one of Cox Automotive's brands, alongside Kelley Blue Book, Manheim, vAuto, Dealertrack, NextGear Capital, CentralDispatch and FleetNet America. Cox Automotive serves car shoppers, auto manufacturers, dealers, lenders and fleets, and it is fed by first-party data and 2.3 billion online interactions a year. Autotrader Private Seller Exchange (PSX) powers peer-to-peer vehicle sales, in which one consumer sells to another. According to Anthropic's case study, PSX uses Claude to write listing descriptions.

Consider a private owner who wants to sell a used car.

1. **The seller supplies input.** The owner provides information about the vehicle.
2. **The system adds verified data.** PSX combines the seller's input with verified vehicle data.
3. **Claude generates the description.** A used vehicle listing description is produced automatically from those two inputs.
4. **A person reviews and edits.** PSX keeps human review and editing in the process to ensure quality and accuracy, and the generated text is shown to the user for validation and acceptance.

Step 4 is not particular to PSX. Cox Automotive's systems also put AI-generated content in front of the user for validation and acceptance in VinSolutions CRM, in Dealer.com managed services and in internal data governance, as an extra layer of oversight for accuracy.

The case study says the approach lets private parties market their vehicles more effectively while maintaining trust in the marketplace. It reports 80% positive feedback from sellers who used the AI-generated listing descriptions.